**Q: I remember Anthropic having a "Notice on Model Training", but I can't find anything by that name now. Did they delete it?**

It was renamed. Look for the "Non-User Privacy Policy" instead. As part of the Privacy Policy changes announced for September 28, 2025, which later had their effective date moved to October 8, 2025, Anthropic updated the Notice on Model Training and gave it that new title. The notice had been published with the December 17, 2024 Privacy Policy update. Since the 2025 change revised the document as well as renaming it, read the Non-User Privacy Policy for the current text and don't rely on a saved copy of the old notice.